**Annotated configuration: a desktop automation agent on Claude Fable 5.2**

The table records the values chosen when an agent that uses computer use and the advisor tool moved off Claude Fable 5.1.

| Setting | Before | After |
| --- | --- | --- |
| Executor model | Claude Fable 5.1 | `claude-fable-5-2` |
| Computer use | `computer_20251124` | `computer_toolset_20260801` |
| Advisor `model` | Claude Fable 5.1 | `claude-fable-5-2` |

**Executor model.** `claude-fable-5-2` is the Claude API ID of Claude Fable 5.2, and all Claude API customers can use it. The alternative, `claude-mythos-5-2`, matches its capabilities but is offered to organizations verified through Anthropic's programs, such as the Cyber Verification Program.

**Computer use.** The agent calls the Claude API, where Claude Fable 5.2 returns an error for the earlier `computer_20251124` tool. Amazon Bedrock is the single platform where that tool is still accepted.

**Advisor.** The advisor tool is in beta and lets the executor, the model doing the task, receive advice from an advisor model. With Claude Fable 5.2 as executor, the advisor has to be Claude Fable 5.2 or Claude Mythos 5.2, which breaks pairings carried over from Claude Fable 5.1. The two model values change together, in new conversations.

**Limits and thinking.** Claude Fable 5.2 and Claude Mythos 5.2 have identical specs. The 1M token context window is already the default and can't go higher. Output tops out at 128k tokens. Adaptive thinking runs on every request, so the agent tunes depth through the effort parameter. Token estimates should use the tokenizer introduced with Claude Opus 4.7.